To get a `managed-settings.json` file for Claude Code into `C:\Program Files\ClaudeCode\` on Windows machines managed by Intune, an administrator can use a script delivered through Intune **Platform scripts**. The anthropics/claude-code GitHub repository has an example that does this, part of a community-maintained set of mobile device management (MDM) templates whose README cautions that they may be incorrect or unsupported. Within `examples/mdm`, that script is:

```
windows/Set-ClaudeCodePolicy.ps1
```